A developer at an elevator maintenance company wants colleagues, rather than Anthropic staff, to do the reviewing for an internal fault-report assistant on Claude Platform. He searches the settings and finds no way to arrange it.

The control is Anthropic Human Review, and an Organization Admin becomes able to turn it off once the organization accepts the terms of Enterprise Frontier Safeguards (EFS), which is in beta and limited to eligible organizations.

One consequence is permanent. On Claude Platform and on Claude Models on Google Cloud (Anthropic managed), turning off Anthropic Human Review for a workspace turns on Access Transparency for that workspace. Access Transparency records Anthropic personnel access to the data it covers, and it can't be turned off once it's on. On Claude Platform on AWS, the triggers are turning on EFS for a workspace or attaching a customer-managed key.